React Native is not supported at this time by the Anthropic TypeScript SDK (`@anthropic-ai/sdk`), the library for calling the Claude API from TypeScript or JavaScript. A second exclusion concerns testing: Jest's `"jsdom"` environment is also unsupported for now. Jest itself is a supported runtime, provided that it is version 28 or greater and is configured to use the `"node"` environment.